**Isn't a coordinator supposed to only delegate? I expected the lead in a Claude Managed Agents coding team to write no code at all.**

In the engineering-lead pattern for multiagent sessions (beta), the lead writes the change itself and delegates the review and testing around it. The sequence, which is spelled out in the lead's `system` prompt, runs like this:

1. The lead makes the code change.
2. In parallel, it briefs three concurrency reviewers and the test writer.
3. It merges the reviewers' findings and removes duplicates.
4. It checks each finding against the code before acting on it.
5. It applies the fixes and has the test writer re-run.

Design decisions and the final summary stay with the lead. Threads are persistent, so the test writer retains its earlier turns when the follow-up arrives.